Clients learn which optional extensions a Model Context Protocol (MCP) server supports by reading what the server returns at initialization. A server that supports the UI extension and has no settings for it sends `"io.modelcontextprotocol/ui": {}` alongside core entries such as `tools`. SEP-2133 (created 2025-01-21, now a Final historical record) puts this in `result.capabilities` of the `initialize` response, shown here for protocol version `2025-06-18`:

```json
"result": {
  "protocolVersion": "2025-06-18",
  "capabilities": {
    "tools": {},
    "extensions": {
      "io.modelcontextprotocol/ui": {}
    }
  },
  "serverInfo": {
    "name": "ExampleServer",
    "version": "1.0.0"
  }
}
```